# Troubleshooting: no PR or MR badge in the Claude Code footer

**Symptom:** Your branch has an open GitHub pull request or GitLab merge request, but the status link that Claude Code normally shows in the footer is missing or out of date.

**The footer says `install gh for PR status` or `gh auth login for PR status`.** Claude Code found no GitHub token. The first hint appears when the `gh` CLI isn't installed and the second when it is. For a github.com remote, provide `GH_TOKEN` or `GITHUB_TOKEN`, or run `gh auth login`. For a GitHub Enterprise host set as `GH_HOST`, provide `GH_ENTERPRISE_TOKEN` or `GITHUB_ENTERPRISE_TOKEN`, or run `gh auth login --hostname <host>`.

**A GitHub remote shows neither badge nor hint.** On any other GitHub host, a missing token produces silence. The one credential accepted there is the token that `gh auth login --hostname <host>` saves.

**A GitLab remote shows nothing.** Confirm that you have Claude Code v2.1.234 or later, a remote that points at gitlab.com or a self-managed GitLab instance, and the `glab` CLI on your `PATH`, signed in through `glab auth login`. Exporting `GITLAB_TOKEN` alone gives no badge, because Claude Code ignores `glab`'s token variables when checking status. After installing `glab` or logging in, restart Claude Code, which looks for both only once per session.

**Nothing appears on either platform.** See whether `CLAUDE_CODE_DISABLE_NONESSENTIAL_TRAFFIC` is set. That variable stops status checks for both pull requests and merge requests.

**The GitHub badge looks stale.** It refreshes as soon as a `git push` succeeds in the session, or a `gh pr` command that changes the pull request does, such as `gh pr create` or `gh pr merge`.